A Java developer who wants to reject one of Claude's tool calls before the function executes can do it from the tool runner's loop. Each iteration of the beta runner yields the assistant message before the tools run, which gives the code a chance to step in. Java is among the SDKs where stepping in really prevents execution, unlike Python and C#, where the function runs regardless. The call to make for this in the Claude API's Java SDK is `runner.setNextParams(...)`.